# Worked Example: Interpreting a Weekday Deployment's Attributes

Suppose a team reads a Claude Managed Agents deployment with the `anthropic_beta_deployment` data source of the Anthropic Terraform provider (public beta). A deployment binds an agent to an environment, credentials, initial events and an optional schedule. In this hypothetical case, the agent works on a GitHub repository called `reports`, has a memory store attached, and runs on weekday mornings.

**Step 1: the time.** `schedule.cron.expression` reads "0 9 * * 1-5". This is a POSIX cron expression with five fields in the order minute, hour, day-of-month, month, day-of-week. Minute 0, hour 9 and days 1-5 together mean weekdays at 9am. The last field ranges from 0 to 7, and both 0 and 7 stand for Sunday.

**Step 2: the zone.** `schedule.cron.timezone` reads "America/Los_Angeles". The attribute holds an IANA timezone identifier, and "UTC" is another example of one.

**Step 3: the repository.** The `resources.github_repository` entry has a `url` with the repository's GitHub URL, plus `mount_path` and `checkout`, all read-only. The container path defaults to `/workspace/<repo-name>`, which for this repository works out to `/workspace/reports`.

**Step 4: the revision.** `checkout` tells the team which code is checked out. A branch is given by `checkout.branch.name`, and a commit by `checkout.commit.sha`, the full commit SHA. When neither was chosen, the repository's default branch applies.

**Step 5: the memory guidance.** `resources.memory_store.instructions` contains the text that tells the agent how to use the attached store. It is specific to this attachment, is limited to 4096 characters, and is rendered into the system prompt's memory section.